The Claude Code CLI, the Agent SDK, and the VS Code and JetBrains extensions work on every provider. So do subagents, hooks, commands, skills, CLAUDE.md memory, plugins, MCP servers, checkpoints, sandboxing, Workflows, OpenTelemetry metrics, and the managed settings file. Three of these behave somewhat differently depending on the provider: MCP servers, subagents, and commands each have provider-specific differences.